On a Mac, and only on a Mac, Claude Code moved to keeping API keys in the macOS Keychain in one of its early releases. Better terminal compatibility was the aim of the other addition in that release, an ANSI color theme. Anthropic delivered both in version 0.2.30 of its terminal coding tool.